**Q: I'm sharing our room booking MCP server with my team through `claude mcp add --scope project`. I passed my API key with `--env` when I set it up for myself. Same thing here, right?**

No, leave `--env` off for API keys at project scope. Claude Code saves a project-scope MCP server in `.mcp.json` in the project's root folder, and your team commits that file. With `--env`, the key itself would be written into `.mcp.json`, where everyone who clones the repository can read it. Your personal setup was different: at user scope, `--env` stores the key in `~/.claude.json` in your home folder, outside the repository. For the shared entry, add the server without the key and put a variable reference such as `${ROOMS_API_KEY}` in its `env` field.